A patent-news summarizer for hardware startups spends fewer tokens now that Claude discards irrelevant lookup results before reading them. The team is choosing a hosting option and wants to keep that saving.

The behavior is dynamic filtering, part of the web search tool from version `web_search_20260209` onward: Claude writes and runs code that filters search results, so only relevant content enters the context window. It needs a Claude 4.6 or later model, or Claude Mythos Preview. Four hosting options offer it: the Claude API, Claude Platform on AWS, Claude Models on Google Cloud (Anthropic managed), and Microsoft Foundry deployments hosted on Anthropic. The qualifiers matter. On Google Cloud, the Google managed offering has only basic `web_search_20250305`, and on Foundry the team should confirm that its deployment is hosted on Anthropic before counting on the feature.